**Q: How does Radix Underwriting for Claude pick comps when it checks a deal's operating expenses?**

A: That job belongs to the `expense-benchmark` skill in the Radix Underwriting plugin. It benchmarks a Radix deal's operating expenses against the 10 closest comparable deals (comps) in the same account. The Claude marketplace listing gives the matching criteria in order: comparables are matched on year built, building type, asset class and quality, then on market and size. Two details shape how the result should be read. The comparison set is the deal's 10 closest matches, and those matches are drawn from the same Radix account as the deal being benchmarked.